**Q: How do I stop Claude's own prose from reaching shoppers in a parts finder? Does forcing a schema do it?**

It depends on what the schema contains. For a non-promptable offering on Claude Platform, meaning one whose product enforces limits on what end customers send or see, one output guardrail is to return your own data rather than free text. Use structured outputs, the Claude API feature that makes replies follow your schema, and have Claude return values that your code looks up, such as product IDs. The shopper then sees entries from your parts catalog.

A schema with an open text field, such as a free-form explanation, doesn't limit anything: that field isn't counted as a limit. Also, if you use a customer-managed key, check what it turns off or changes, because structured outputs are affected with some models.